A platform engineer passes a team configuration file to Claude Code with `--settings` and expects every Remote Control session to follow it. Two different errors can involve that file. The first stops Remote Control itself from starting:

```
Remote Control did not start, because sessions would skip part or all of the --settings file
```

The second appears later and stops a single session:

```
The settings file <file> has changed since Remote Control started, so this session did not start
```

He hits the second one after a teammate edits the file at lunchtime. The wording tells him where to look. With the first message, the sessions would have ignored some or all of his settings. With the second, Remote Control was already running, and the named file was modified afterward.